An IT manager with a small team and a crowded calendar is planning a trial of a new security platform. He needs to know how much setup time to block out and when he will see something useful.

For Artemis, the Claude-based platform from the cybersecurity startup of that name, Anthropic's case study gives several timings. Integration takes less than an hour. Customers begin receiving environment-specific intelligence, findings tailored to their own systems, within minutes of connecting their first data source. The case study also cites environment-specific intelligence within 24 hours of initial integration that highlights security posture gaps and cloud spend optimization opportunities. Going by these claims, he can schedule under an hour for setup and plan a review of gaps and cloud costs for the following day.